**Custom Agent Skills**

Custom Agent Skills are Skills that developers build themselves and upload through the Claude API for specialized tasks. An Agent Skill extends Claude's capabilities with expertise for a kind of work. Anthropic provides pre-built Skills in the API for PowerPoint (`pptx`), Excel (`xlsx`), Word (`docx`) and PDF (`pdf`), and custom Skills let a team add domain-specific expertise of its own. The API is not the only place for Skills, since they can be used in Claude Code too.